**Simplest possible schema for a pick-one field in MCP elicitation? My values are already plain words.**

Use `UntitledSingleSelectEnumSchema`, defined in SEP-1330, the Model Context Protocol (MCP) proposal created on 2025-08-11. It is a single-select enum with no per-value titles:

```typescript
export type UntitledSingleSelectEnumSchema = {
  type: "string";
  title?: string;
  description?: string;
  enum: string[]; // Plain enum without titles
};
```

It relies on the ordinary JSON Schema keyword `enum`, which makes it the simpler option when the values are human readable. An instance could be:

```json
{ "type": "string", "title": "Size", "enum": ["Small", "Medium", "Large"] }
```

Only `type` and `enum` are required, while `title` and `description` are optional. The SEP is a historical record, so verify against the current MCP specification.